**Interactive sign-in and Resumable Messages**

Interactive sign-in with the CLI is one way to authenticate Resumable Messages (beta) requests on the Claude API: you sign in, and the requests take their access token from that sign-in. Other credentials are also available on the Claude API. A cloud platform, such as Amazon Bedrock, Claude Platform on AWS or Microsoft Foundry, works differently. There you use the platform's own credentials and learn its rules for this feature first, because some of those rules prevent a lost resumption token or a higher cost.